**Q: I launch Claude Code at the top of our monorepo and it keeps picking up CLAUDE.md files from packages I never touch. Can I turn those off?**

Yes, with the `claudeMdExcludes` setting. When you start from the repository root, any subdirectory's CLAUDE.md can load on demand as the session goes on. `claudeMdExcludes` takes a list of paths or glob patterns, and the files they match are skipped and never load:

```json
{
  "claudeMdExcludes": [
    "**/packages/web/**"
  ]
}
```

Reserve it for directories you never work in, such as packages owned by other teams, legacy code, or vendored subtrees. The list is static, so it is a poor tool for switching focus between tasks. One exception to know: a managed CLAUDE.md file deployed by your organization still loads even if a pattern matches it.